**Edit and Write speed in the VS Code chat panel**

Edit and Write became faster in the VS Code chat panel with Claude Code 2.1.309. After each edit there is a wait for new problems, and the release shortened it. The wait is now 0.75 seconds in most cases, down from 1 to 1.5 seconds.